**Annotated listing: reading a `multiagent` block line by line**

This Python SDK call defines a Claude Managed Agents (beta) agent that writes the code itself and has a second model available for advice. The SDK sets the `managed-agents-2026-04-01` beta header automatically.

```python
agent = client.beta.agents.create(
    name="Backend engineer",
    model="claude-sonnet-5-6",
    system="You implement backend features end to end.",
    multiagent={
        "type": "multiagent_20261001",                                # A
        "advisor": {"type": "enabled", "model": "claude-opus-5-6"},   # B
        "subagents": {"type": "disabled"},                            # C
        "workflows": {"type": "disabled"},                            # D
    },
)
```

**A.** Under this block type, subagents and workflows start out enabled. Lines C and D exist because of that default.

**B.** This member hands the session's primary thread an advisor, which is a model it can consult partway through a turn. Typical uses are planning how to approach a feature, finding a way forward when stuck, and getting a review before finishing. The object is complete as written: `type` and `model` are its only fields. Enabling it also reserves the name `anthropic.advisor`, and from then on listing an agent with exactly that name returns a 400.

**C.** Disabling subagents leaves the agent with no roster of workers to delegate to. The advisor is unaffected, because it functions with or without a roster.

**D.** Workflows are turned off for the same reason: this agent does the work itself.

A team that later enables subagents or workflows keeps line B where it is. The advisor never moves into `subagents.predefined_agents` or `workflows.predefined_agents`.